"Claude Code: Add to Chat" is a command added to the VS Code Explorer's right-click menu in Claude Code 2.1.327. It @-mentions the selected files and folders in the chat. The same release sped up @-mention file search in large workspaces when `rg` is on the `PATH`; results now rank much as they do in the terminal, with less tolerance for typos.